**Who can use BioRender inside Claude?**

*Do I qualify for the BioRender integration in Claude? And is my Claude login enough?*

The BioRender integration for Claude is available to all BioRender users who have an active account. Your Claude login isn't enough by itself: you must also log in with your BioRender credentials, because that step authenticates the connection between Claude and BioRender. After it is connected, you can search BioRender's templates and your own files directly.

One exception can stop you early. Some workplaces need an admin to turn BioRender on first, so if you use Claude through your employer or institution and can't connect BioRender, check with your admin about whether it has been enabled.